**`Error: Workspace not trusted` from `claude ultrareview`**

Running Claude Code's `claude ultrareview` with `CI=true` or with no terminal can end in `Error: Workspace not trusted`. If all your reviews begin in folders you trust, and only then, you can prevent that exit with `CLAUDE_CODE_DISABLE_ULTRAREVIEW_TRUST_CHECK=1` in the launch environment; a settings `env` block is the wrong place for it. Support starts at Claude Code v2.1.309. As of v2.1.314, `/ultrareview` and `/code-review ultra` skip their trust check under the variable too. The command continues to ask whenever it is able to.

```bash
export CI=true
export CLAUDE_CODE_DISABLE_ULTRAREVIEW_TRUST_CHECK=1
claude ultrareview
```